**Q: I do company and market research most days. Beyond plain searching, does Parallel for Claude add anything for that sort of work?**

It does, through its CLI skills, the skills tied to the Parallel command-line tool. The plugin's listing in the Claude marketplace says these skills add three capabilities for company research and market research: data enrichment, FindAll, and web monitoring.

Data enrichment means adding web-sourced fields, such as CEO names, funding and contact info, to lists of companies, people or products. It is handled by the `parallel-data-enrichment` skill. These three additions come on top of the Parallel plugin's base functions of web search, web research and web scraping for public pages.